**Opening up tool scripting when two policies require the sandbox**

Priya manages build machines for a game studio. She wants developers to be able to have Claude script its tool calls, but her MDM profile limits network hosts, and Claude Code managed settings on the Linux SSH hosts require the sandbox too.

She needs to allow Code Mode, the experimental Claude Code feature in which Claude writes scripts that call its tools. In Claude Desktop on third-party (3P) 19.39161.0 or later, this takes two steps:

1. Set `codeModeWithSandboxEnabled` to `true` in Claude Desktop's configuration.
2. Where Claude Code managed settings on a device or an SSH host also require the sandbox, set `sandbox.allowCodeMode` to `true` in each such file or profile.

Each developer still turns Code Mode on in their own Claude Code `settings.json`. The scripts run outside the sandbox and can reach hosts outside `allowedEgressHosts`.